`owner_type` is an optional string argument of the `anthropic_beta_plugin_marketplaces` data source in the Anthropic Terraform provider. It selects plugin marketplaces by who owns them and has two available values. `organization` stands for the organization's plugin marketplaces, and `user` stands for members' personal plugin marketplaces. This setting in the data source's block asks for the organization's marketplaces:

```hcl
owner_type = "organization"
```